**Which tools come with the Tripadvisor plugin for Claude?**

Three tools appear on the Tripadvisor plugin's listing in the Claude marketplace:

- `compare_hotels`
- `hotel_details`
- `search_hotels`

A tool here is a function that the plugin's server exposes so that Claude can query Tripadvisor's hotels data. The listing gives the three names without describing each one separately. It describes the server as a whole, saying that its functions search for hotels in an area and retrieve hotel details, photos, reviews, review ratings, availability, pricing, and nearby points of interest.